Adam Ward, a field marketer at Anthropic, recommends writing instructions for Claude Code in plain language. His wording in an August 24, 2026 article is: "Brief Claude the way you'd brief a new colleague and Claude will do the rest." The recommendation comes from his own experience building a personalized weekly Slack digest for sales reps, and he pairs it with advice to version each instruction document.